If there is an account whose data you wouldn't give Claude, or whose actions you wouldn't let Claude take, keep it signed out of the browser that Claude works in. With the beta browser toolset in Anthropic's Python and TypeScript SDKs, this applies whenever the driver, the code controlling the browser, runs against more than a throwaway browser. You meet the rule through your choice of browser profile, made before the driver runs.